Four differences await a Messages API application that trades Claude Sonnet 5.5 for Claude Opus 5.6, and they are not the only ones. Input tokens and output tokens each cost more. The default effort drops. A data retention requirement applies to the new model. The fourth shows up as a rejected request: Claude Opus 5.6 does not accept a thinking setting whose type is `between_tools`.